An empty `elicitation` capability object has a defined meaning in Model Context Protocol (MCP) proposal SEP-1036, created on 2025-07-22. It is equivalent to declaring support for `form` mode only, the in-band mode in which servers request structured data from users:

```json
{
  "capabilities": {
    "elicitation": {}
  }
}
```

The rule exists for backwards compatibility. A client that sends this object during initialization has not declared support for `url` mode, the out-of-band mode that the proposal introduced. SEP-1036 is Final, and the current specification is authoritative.